**Interview question with a model answer: isolating tenants on the Claude API**

*Question.* Your multi-tenant product calls the Claude API from one organization and labels requests with `metadata.user_id`. A colleague says tenants are therefore isolated from each other's policy violations. Do you agree, and what would you change?

*Model answer.* I disagree. That field is free text, and on a platform without user profiles it is the most that tells tenants' requests apart. All of them still arrive under one organization. Anthropic's automated safety classifiers run over API traffic, so one tenant can trigger an enforcement action that covers the whole organization.

I would create a Claude Platform user profile for each end customer. A restriction or ban can then apply to the offending customer's profile, and when it does, other tenants' requests are unaffected.

*Follow-up.* How much tenant data does that take?

*Model answer.* It takes as much as we choose. No identifying information is required, a name and metadata are optional, and Anthropic doesn't verify what we send. A modest body for `POST /v1/user_profiles` could be:

```json
{
  "external_user_details": {
    "reference_id": "user-4821",
    "account_status": "active"
  },
  "metadata": {
    "plan": "pro"
  }
}
```

The optional `external_user_details` object also takes fields such as `entity_type`, `country`, `onboarded_at` and `email_hash`. The `metadata` object is separate and stays at the top level. Whether the body is empty or detailed, the response is the profile with its `uprof_` ID.

*What interviewers listen for.* A strong candidate says that enforcement "can" be limited to one profile and doesn't present it as certain.